Ingrid manages infrastructure at a logistics company. Her network team insists that outbound traffic cross their inspection server, while finance wants one place to see how much each engineering team uses Claude Code. She assumed she had to pick one demand and disappoint the other group.

Claude Code treats these as two separate configurations, and an organization can run both together. A corporate proxy, which routes traffic through an HTTP/HTTPS proxy server, answers the network requirement. An LLM gateway, a service placed between Claude Code and the cloud provider that handles authentication and routing, answers the management requirement, including usage tracking across teams.

Ingrid sets `HTTPS_PROXY` or `HTTP_PROXY` for the proxy and a base URL variable such as `ANTHROPIC_BASE_URL` for the gateway. Either piece is worth configuring when an organization has specific network or management requirements.